**Does effort coverage differ between Google-managed Claude on Google Cloud and Anthropic-hosted Microsoft Foundry?**

It is the same on both. Claude Models on Google Cloud (Google managed) and Microsoft Foundry (hosted on Anthropic) list the effort parameter, which controls how many tokens Claude spends, for the Messages API only; neither lists it for Managed Agents. Their shared models are:

- Claude Fable 5.2, Claude Fable 5.1, Claude Fable 5
- Claude Mythos 5.2, Claude Mythos 5.1, Claude Mythos 5
- Claude Opus 5.6, Claude Opus 5.5, Claude Opus 5, Claude Opus 4.8, Claude Opus 4.7, Claude Opus 4.6, Claude Opus 4.5
- Claude Sonnet 5.6, Claude Sonnet 5.5, Claude Sonnet 5, Claude Sonnet 4.6
- Claude Haiku 5.5

Send the level as `output_config.effort`.